**Importing cookbook agent code outside a notebook**

Reusing a recipe's agent code outside its notebook depends on where Python is started. For the imports to resolve, the interpreter has to be run from the `claude_agent_sdk/` directory. This optional, final setup step belongs to the Claude Agent SDK recipes in Anthropic's claude-cookbooks repository, and it applies to the companion code that comes with the foundations recipes, for example the `research_agent/` package.